An auction-house cataloging tool chats with staff about each lot, counts tokens before big requests, and submits nightly batches of descriptions. Its maintainer, writing a README, wants to mark which calls leave a conversation briefly stored on the server.

That storage comes from message threads, a Claude Platform beta (header `message-threads-2026-08-12`). Their data handling terms name one applicable endpoint: `/v1/messages` when the request includes `thread`, as in:

```json
"thread": {"type": "create"}
```

For those requests, the conversation, system prompt and tools are held in memory, encrypted under a server-managed key, never written to durable storage, and deleted no more than 1 hour after last use. They are not eligible for zero data retention or HIPAA.

Only the staff chats can carry that mark. A token counting request with `thread` returns a 400 error, and a Message Batches item with `thread` ends with an `invalid_request_error`.